**Q: I've got a scheduled Cowork task that isn't part of any project. Does it know the things Cowork remembers about me, and will it learn from its runs?**

It can read memory, but it doesn't add to it. In third-party deployments, Claude Desktop v4.23118.0 (2026-11-05) added memory to scheduled Cowork tasks that are not in a project. When memory is on, such a task can read what Cowork remembers. It does not save new memories, so don't count on a scheduled run to record something in memory for later. Check that memory is on if the task seems unaware of what Cowork remembers.